**Virtual Machine Platform feature for Claude Desktop**

**Virtual Machine Platform** (`VirtualMachinePlatform`) is an optional Windows feature that should be enabled on every device before Claude Desktop for Claude for Government is rolled out. It is one of the requirements for the virtual machine used by Cowork, the agentic workspace in Claude Desktop, and by Advanced file analysis in Chat. One way to enable it is from an elevated PowerShell session:

```powershell
Enable-WindowsOptionalFeature -Online -FeatureName VirtualMachinePlatform -All -NoRestart
```

Restart the device afterward so that the feature takes effect.